A real estate agent subscribed to Claude on her iPhone and has been preparing a message asking the Claude Support team for her money back. That message would go to the wrong place. A plan paid for on Claude for iOS is purchased through the Apple App Store, and Apple processed the payment.

Only Apple can review the request and issue a refund. The Claude Support team has no access to App Store charges and can't refund them. Her request belongs at reportaproblem.apple.com, where she signs in with the Apple Account used for the purchase. Apple grants App Store refunds at its own discretion, so approval isn't guaranteed. She should also remember that asking Apple for a refund leaves the subscription running until she cancels it.